**Q:** I used the old Claude Science desktop app almost daily for literature reviews and figures, and I ran the heavy analyses on remote machines. Now that it lives in Claude, what can I still do? I'm worried it's a stripped-down version.

**A:** It's the same Claude Science, now in Claude. After you turn on Claude Science (beta) in Claude, you can still analyze data, connect to remote compute, search scientific databases, review the literature, and create reproducible figures. Some connections from the standalone app need setting up again, and remote compute is one of them.

If you're on a Team or Enterprise plan, your admin may need to turn on or allow Claude Science before you can use it. Remote compute may need the admin's permission too.